**Q: I assumed every update to a Claude Code Security scan project would list what changed, but `updated_fields` is empty on a paused project's event. Am I reading the Compliance API wrong?**

You're reading it correctly, but the assumption is off. In `GET /v1/compliance/activities`, the `claude_code_security_scan_project_updated` activity has an optional `updated_fields` array of strings that names the project settings that changed. It is empty unless `action` is `"settings_updated"`. For a pause, an archive or any other action, the `action` value describes the state change.

The relevant fields of a settings change look like this:

```json
{
  "type": "claude_code_security_scan_project_updated",
  "action": "settings_updated",
  "updated_fields": ["scan_effort"]
}
```

Check `action` first, and read `updated_fields` only when it equals `"settings_updated"`.